Anthropic's guide "Building Effective AI Agents" cites internal Anthropic research comparing multi-agent systems, where several specialized agents divide a task, with single-agent systems, where one agent does all of it. The research showed multi-agent systems outperforming single-agent systems by 90.2%. That figure applies to a specific condition: complex tasks that require pursuing multiple independent directions simultaneously.